**Q: I've been going through the side effects of the EUDR compliance plugin before we use it. My understanding is that plot shapes get sent to an outside site to be measured, and that setting a farm boundary overwrites the earlier one. Have I got that right?**

Yes, on both points. The Claude marketplace listing for the EUDR compliance plugin, which checks farm plots for forest loss after the EU Deforestation Regulation cut-off, says that its plot and farm tools send plot geometry to emem.dev for measurement. It also says that setting a farm boundary replaces the old one, so the new boundary takes the place of the previous one. The listing gives both behaviors as examples of tools that do more than read.